Estoppel certificates, common area maintenance (CAM) reconciliations and tenant ledgers all rely on leases, so they can be checked against those leases. A connector for commercial real estate deal documents, available to add to Claude from the Claude marketplace, describes performing that comparison for all three document types. Its name is CREparser Deal Review.